The `prompts/` folder of the knowledge-wiki quickstart (anthropics/claude-quickstarts) holds four files. `analyzer_system.md` and `organizer_system.md` make up the consolidation method, the stage where filed content is checked and the wiki is tidied; each ends in an instructions block that the notebook fills when it creates the agents. `lead_system.md` is the lead agent's prompt, with the run's standing rules and the report's shape. `baseline_system.md` is the baseline analyst's prompt.